**Where Anthropic located the value of skills**

A collectively built knowledge base is where the real value of skills lies, in Anthropic's view: expertise gets captured and transferred across teams, and every agent becomes more capable than the last. The company tied this to an architecture for general agents that it said it was converging on, in which skills, folders of packaged domain expertise, supply the paradigm for shipping and sharing new capabilities. Anthropic made the argument in its article dated January 22, 2026, "Building agents with Agent Skills."